**Referencing an MCP server by name**

Matching names can stand in for matching URLs in a plugin's MCP config. When the server name written in the config is the same as the name of an MCP directory entry, the match is handled just as a URL match would be. This matters for servers with dynamic endpoints, whose directory entries carry no `url` because an admin supplies the endpoint at connection time. The behavior is described by the cowork-plugin-customizer skill, part of Anthropic's cowork-plugin-management plugin.